A platform connected to Claude for Financial Advisors, Anthropic's plugin of advisor workflows for Claude Cowork, can return health flags on the funds in a portfolio, with fund ideas alongside them. That material can arrive through more than one read: the platform's own fund-health read, or a further one such as concentration and flagged issues. One set of rules governs it in either case, and the plugin keeps that set in `partials/rules/fund-health.md` in the `anthropics/claude-for-financial-advisors` GitHub repository.